Bids are due Friday for a museum's audio-guide script writer, and the museum hasn't yet picked a cloud vendor. A freelancer wants to propose Claude but must state where it can be reached if the client prefers not to call Anthropic's own service.

The interface to propose is the Messages API, Claude Platform's direct model prompting access. Beyond the Claude API itself, it is offered through three vendors:

- **AWS:** Amazon Bedrock, Amazon Bedrock (bedrock-runtime), and Claude Platform on AWS
- **Google Cloud:** Claude Models on Google Cloud, either Anthropic managed or Google managed
- **Microsoft:** Microsoft Foundry

Counting the Claude API, that makes seven platforms, and the Messages API is available for all models on each. The freelancer can put these six alternatives in the bid under their exact names, and the museum can settle on AWS, Google Cloud, or Microsoft afterwards.